**Q: Which policy keys force the Claude Desktop app onto Claude Console sign-in?**

For Claude Desktop v4.16336.0 or later, set these in the Claude Desktop policy to move the app to a third-party (3P) deployment:

- `inferenceProvider`: `anthropic`
- `deploymentMode`: `3p`
- `disableDeploymentModeChooser`: `true`, for as long as any device is on an earlier version, since those versions ignore `deploymentMode`

On Windows the policy belongs in `HKLM`, and on macOS it goes out as a machine profile. If Claude Code's managed settings have `forceLoginMethod` set to `"console"`, you can leave that in place. Ahead of rollout, review the 3P column of the feature comparison and how your Claude Code settings apply on 3P.